**Decision Guide: Which Bonsai Feature Fits the Need?**

Bonsai calls itself the all-in-one CRM (customer relationship management) and business tool for freelancers, solopreneurs and consultants. Its argument is that clients, proposals, projects, time and invoices sit together in one place, which removes the need for a separate app for each. With the Bonsai plugin for Claude, the practical question is which feature answers a given need.

**If you need a client's history,** use the CRM feature. It shows each client's emails, meetings, documents and invoices, and it is also where contacts, companies and notes are added. Bonsai presents it as a way to avoid digging through an inbox.

**If the work isn't won yet,** use deals. Leads are tracked there, each deal can be given a value, and deals move through your pipeline stages. Bonsai says the result is knowing what work is coming and which leads need a follow-up.

**If the work needs a plan and a limit,** use projects. A project can carry tasks and due dates, and its budget can be expressed in either money or hours. "Start a $5,000 website project for Acme" is an example of a money budget.

**If it is time to charge the client,** use invoices, and choose among one-off, recurring and subscription types. Line items can be added, and tracked time can be billed, as with a request like "Invoice Acme for 10 hours at $150."